**What pitfalls does Anthropic's cash-flow-snapshot skill already know about?**

Five of them. The cash-flow-snapshot skill belongs to Anthropic's Small Business plugin in the GitHub repository anthropics/knowledge-work-plugins, and its reference file `gotchas.md` lists known edge cases and connector failure modes:

1. QuickBooks accounts receivable (AR) aging includes invoices that were already collected.
2. PayPal settlement lag varies by transaction type.
3. CSV column names are inconsistent across accounting exports.
4. Fixed costs hide in one-off accounts payable (AP) entries.
5. The confidence band formula breaks when the mean payment lag is zero.

Each entry in the file pairs a "Bad" approach with a "Good" one for Claude to follow when building the forecast.